Three routes supply Node.js to a dev container that is meant to have the Claude Code CLI. Node.js can arrive with the base container image, it can come from the Node.js feature added to devcontainer.json, or it can be left to an automatic, best-effort installation attempt. That attempt is made by the component that has the Node.js and npm requirement in the first place: the claude-code feature from the repository anthropics/devcontainer-features.